**I found the anthropics/courses repo on GitHub. Since I want to build with tools, I assume Tool use is where Anthropic says to begin?**

No, Tool use comes last in the suggested sequence. The README of anthropics/courses suggests completing the five courses in this order:

1. Anthropic API fundamentals
2. Prompt engineering interactive tutorial
3. Real world prompting
4. Prompt evaluations
5. Tool use

That sequence begins with the essentials of the Claude SDK, moves to prompting techniques and their use in complex prompts, continues with measuring prompt quality, and ends with tool use in workflows with Claude. Anthropic words the order as a suggestion: "We suggest completing the courses in the following order."